Reviewing proposed calendar edits together, and optionally looking at a visual view of the optimized schedule before it is applied, is how changes are handled by one scheduling listing in the Claude marketplace. The listing is for Reclaim.ai, which states that every calendar change is prepared as a draft so the user can look over the changes holistically.